"The key covers everything, so why is the Lisbon site missing?" A call-center operator's developer holds a Compliance Access Key for the Claude Enterprise parent organization, and his tool overview shows only headquarters.

A Plugins API or Connectors API read covers one organization per call. A key that covers the parent reads the linked organization it was created in, unless the `organization_id` query parameter names another. That parameter takes a linked organization's UUID or its `org_`-prefixed ID. He can get each `uuid` from `GET /v1/compliance/organizations` and make one call per site:

```bash
curl --fail-with-body -sS \
  "https://api.anthropic.com/v1/organizations/connectors?organization_id=91012d09-e48b-438e-a489-1bebfd8fa6f9" \
  -H "x-api-key: $ANTHROPIC_COMPLIANCE_ACCESS_KEY" \
  -H "anthropic-version: 2026-10-21" \
  -H "anthropic-beta: ce-connectors-2026-09-16"
```

The key needs `read:compliance_org_data`, and the Compliance API must be on. The Connectors API is in beta for Claude Enterprise and isn't available with HIPAA readiness enabled.